A chemistry teacher records her explanations in one take. The content is sound, but playback shows gaps while she finds her notes, a habit of saying "you know," and a moment where she misspeaks and starts the sentence again. Fixing each flaw separately would eat her evening.

Her recordings are in Tella, so the clean-up feature of the Tella connector for Claude applies. Tella's listing in the Claude marketplace describes it as removing silences, filler words and mistakes in one request. Because the connector brings her Tella library into Claude and works through plain language, she names the video and asks Claude to take out all three kinds of flaw together, with no need for three separate messages.